A legal operations lead at a software company was planning a rollout and had to decide who should be invited to the training session. He wondered whether a contracts tool was for the lawyers alone.

The Commercial Counsel plugin in Anthropic's claude-for-legal repository lists four roles, each with its own primary workflows. Commercial counsel use it for vendor agreement review, escalation routing and stakeholder summaries. Contracts managers and paralegals use it for NDA triage, renewal tracking and first-pass review. Procurement benefits from renewal awareness and receives stakeholder summaries, which are short business translations of a legal review. Sales and business development (BD) staff use self-serve NDA triage before pinging legal.

His invitation list therefore reaches past the legal department to procurement and sales. Whoever runs a workflow, the plugin's output is still a draft for attorney review.